A distributor of generic medicines based in Dubai sells across the Gulf and is exploring deals in India, South Africa and Latin America. Its compliance officer doubts that a research tool built around American and European regulators would reach any of those markets.

The Claude Marketplace listing for Rhizome AI shows that it does, on Enterprise accounts. Under the label "More," the listing names Argentina ANMAT, India CDSCO, South Africa SAHPRA, Saudi SFDA, Türkiye TİTCK, Israel MoH and UAE EDE. These seven authorities are part of the 50+ additional databases that Enterprise accounts can search, all translated to English. For the distributor, UAE EDE and Saudi SFDA cover its home region, while CDSCO, SAHPRA and ANMAT cover the new targets. Access depends on holding a Rhizome AI Enterprise account.